**Code review: the graph query helpers**

These two Python helpers come from the Claude Cookbook knowledge graph guide. `G` is a NetworkX graph whose edges carry a `predicate`, `client` is `anthropic.Anthropic()` from the Anthropic Python SDK, and `SYNTHESIS_MODEL` is `"claude-sonnet-5-5"`.

```python
def serialize_subgraph(center: str, hops: int = 2) -> str:
    nodes = {center}
    frontier = {center}
    for _ in range(hops):
        nxt = set()
        for n in frontier:
            nxt |= set(G.successors(n)) | set(G.predecessors(n))
        frontier = nxt - nodes
        nodes |= frontier
    sub = G.subgraph(nodes)
    lines = [f"({s}) --[{d['predicate']}]--> ({t})" for s, t, d in sub.edges(data=True)]
    return "\n".join(sorted(set(lines)))

def ask(question: str, graph_context: str | None = None) -> str:
    if graph_context is not None:
        prompt = f"""Answer using only the knowledge graph below. Cite the specific edges that support your answer.
<graph>
{graph_context}
</graph>
Question: {question}"""
    else:
        prompt = question
    response = client.messages.create(
        model=SYNTHESIS_MODEL,
        max_tokens=4096,
        messages=[{"role": "user", "content": prompt}],
    )
    text_block = next((b for b in response.content if b.type == "text"), None)
    if text_block is None:
        raise ValueError(f"No text block in response (stop_reason={response.stop_reason})")
    return text_block.text
```

**Traversal.** Each hop takes the union of successors and predecessors, so a node that only points at the center is still collected. The default reach is two hops. `sorted(set(lines))` drops repeated edges and orders the remaining lines.

**Prompt.** With graph context, Claude is told to use only the graph and to cite supporting edges, and the triples sit between `<graph>` tags ahead of the question. Without context, the bare question is sent, which gives a comparison case.

**Token limit.** The value 4096 for `max_tokens` is deliberate: it leaves room for adaptive thinking before the answer.

**Reading the response.** The function does not assume that the first content block holds the answer. It searches `response.content` for the first block of type `"text"` and returns its `.text`. When there is none, the `ValueError` includes `response.stop_reason`.